# Code review: a Python check that lets Haiku through on Bedrock

The pull request adds a helper to our admin tool. It tells staff whether a model can carry customer traffic under Enterprise Frontier Safeguards (EFS), the beta offering that lets our eligible customers use supported Claude models with their safety data in a bucket that we or they hold.

```python
EFS_ON_AWS = {
    "claude-fable-5-2",
    "claude-fable-5-1",
    "claude-fable-5",
    "claude-haiku-5-5",
}

def efs_supported_on_aws(model_id):
    return model_id in EFS_ON_AWS
```

**Comment 1: "AWS" is two platforms.** Amazon Bedrock (bedrock-runtime) and Claude Platform on AWS have different coverage, so one set cannot describe both. Bedrock names three models for EFS customer traffic: Claude Fable 5.2, Claude Fable 5.1 and Claude Fable 5. Claude Platform on AWS names no individual models and gives its support as "All models". Both are in beta on the Messages API.

**Comment 2: the Haiku entry is wrong for Bedrock.** Claude Haiku 5.5 and Claude Haiku 4.5 are named for the Claude API and Claude Models on Google Cloud (Anthropic managed). No Haiku model is listed for Bedrock or for Claude Models on Google Cloud (Google managed). A customer on AWS who wants a model outside the Fable family belongs on Claude Platform on AWS.

**Requested change:**

```python
FABLE_ONLY = {"claude-fable-5-2", "claude-fable-5-1", "claude-fable-5"}

def efs_supported_on_bedrock(model_id):
    return model_id in FABLE_ONLY
```

**Comment 3: reuse the set.** Claude Models on Google Cloud (Google managed) is limited to the same three Fable models, also in beta through the Messages API. The tool should remind staff that Bedrock and the Google managed platform each have their own setup steps to follow at the start.